An enterprise client emails Henrik, an account support specialist, with a bundle of questions: when a planned feature will ship, what their contract says about renewal price, and why their specially configured setup behaves oddly. He has found plausible answers and is tempted to send them.

The `/customer-research` skill in Anthropic's customer-support plugin says certain subjects call for escalating or verifying rather than answering directly. They include:

- product roadmap commitments or timelines
- pricing, legal terms or contract-specific questions
- security, compliance or data handling questions
- a specific customer's custom configuration

All three of Henrik's questions land on this list. The ship date is a roadmap timeline, the renewal price is a pricing and contract matter, and the unusual setup is a custom configuration. Under the skill, each should be verified or passed to the right team before the client gets a reply.